**Our tenant keeps "Let users access the Office Store" switched off. I take it that rules out Claude for Excel?**

It doesn't. The standard Microsoft 365 Admin Center route does ask you to turn that setting on, but where it's disabled, admins deploy Claude for Excel with a custom manifest XML file instead. Download the Excel manifest from:

```
https://pivot.claude.ai/manifest-excel.xml
```

Then upload it by following Anthropic's "Deploy with a custom manifest" steps, choosing the Excel manifest as the file you upload in the first step. Once it's deployed, users activate the add-in from Tools, Add-ins on Mac or Home, Add-ins on Windows.